**Why seconds saved cannot be quoted in advance**

The same latency change can save different amounts of time in two Claude API applications, or in one application at different hours. Timing varies with which model is called, what the workload looks like, how heavy traffic is, the time of day, and network conditions. With that many variables, no fixed figure in seconds holds for a lever. What can be predicted ahead of timing it is only the direction of the effect, and this is all that a lever's expectation describes.